The Jaz Accounting plugin in the Claude marketplace includes a group of tools for accounts. Its listing names `list_accounts`, `search_accounts`, `create_account`, `update_account` and `bulk_upsert_chart_of_accounts`. A chart of accounts is the organized list of accounts in a set of books, and "upsert" means to update a record or insert it if it is new. Two further tools, `get_organization` and `get_my_context`, appear at the head of the plugin's tool list, just before the account tools.